An app built on the Claude Agent SDK that has set `setting_sources` (Python) or `settingSources` (TypeScript) may find that its project-level allow, deny, and ask permission rules no longer take effect. The thing to check is whether the value includes `"project"`, which is required for those rules to apply once the option is set. Apps that leave the option unset need nothing extra, because Claude Code's default is to read the rules stored in `.claude/settings.json`.